Omar's script removes a list of Artifacts for an engineering consultancy, and he wants each reply matched to the item it concerns. So far he has been pairing requests and replies by their order, which feels fragile.

The response body of the Claude Compliance API's Delete Code Artifact endpoint, `DELETE /v1/compliance/apps/code/artifacts/{artifact_id}`, already carries what he needs. On success, `type` holds the constant string `"code_artifact_deleted"`, which confirms the deletion, and `code_artifact_id` holds the ID of the Code Artifact that was deleted.

Omar can check `type` for that constant and then tick off the entry in his list whose ID equals `code_artifact_id`. The body includes an `id` field with the same value, but it is deprecated. His records should also reflect that a 200 means the irreversible deletion is initiated and the Artifact is claimed, while content removal completes asynchronously.